Agent teams, message bus and shared state are three of the five multi-agent coordination patterns in Anthropic's article "Building multi-agent systems: When and how to use them" (January 23, 2026). With agent teams, a coordinator assigns work to teammates that persist across assignments, which suits parallel, independent, long-running subtasks. With a message bus, agents publish and subscribe through a router, which suits event-driven pipelines with a growing set of agents. With shared state, agents read and write a shared store directly and have no central coordinator, which suits collaborative work where agents build on each other's findings.